**Installing the CLI for the Kotlin LSP plugin**

The Kotlin LSP plugin for Claude Code depends on a command-line tool, the Kotlin LSP CLI, which has to be installed before the plugin is used. Its listing gives this command:

```
brew install JetBrains/utils/kotlin-lsp
```

Java 17 or later is required. After the CLI is installed, the plugin activates automatically on Kotlin files.